A rollout checklist for an agent change in Claude Managed Agents (beta) has two items beyond the update itself. Look through the application's code for a pinned version and move it to the new one. Then find every other agent that lists the changed agent, and update each of those with its list resent, giving the new version or no version at all. Without that resend, the listed version stays in force. The lists in question are `subagents.predefined_agents` and `workflows.predefined_agents`.